**Q: Where do I get the tab IDs for the browser state I send to Claude? Also, a freshly opened tab has no title or address yet, so what goes in those fields?**

You assign the IDs yourself. In the Claude Messages API, each entry in a `browser_state` block's `tabs` array has a caller-assigned `tab_id` that is unique within that inventory and 1 to 4096 characters long.

For the blank tab, send empty strings. The page `title` and `url` may each be empty and can run up to 4096 characters. `tab_id` cannot be empty. The `active` boolean is optional on an entry, but exactly one entry in a non-empty `tabs` array must have `active: true`.

```json
{"tab_id": "tab-7", "title": "", "url": "", "active": true}
```